A university lecturer is preparing a class on how AI tools connect to engineering software. For one slide he wants to show where a STAAD.Pro connector for Claude does its work: on the user's computer or on a remote service.

His example is the OpenSTAAD MCP Server, made by Bentley Systems Inc. Its Claude marketplace listing describes it as "Privacy-first" and gives three statements: "All processing happens locally on your machine. No data is sent to the cloud. No telemetry." Telemetry here means usage data reported back by software.

These are Bentley's claims in its description of the server, so the lecturer attributes them to Bentley on the slide. He can add a related fact about local operation: the server requires STAAD.Pro to be installed locally and running.